An email-drafting tool builds every instruction message with one shared helper that may attach tool changes, output settings or a cache marker. After the developer makes some instructions expire after a single reply, three new Claude API errors show up:

```text
messages.3: a turn-scoped system message supports text blocks only (clear_at: 'next_user_message')
messages.3: output_config is not permitted on a turn-scoped system message (clear_at: 'next_user_message')
messages.3.content.0: cache_control is not permitted on a turn-scoped system message (clear_at: 'next_user_message')
```

A turn-scoped system message is a `role: "system"` message with `clear_at: "next_user_message"` (beta header `mid-conversation-system-clear-at-2026-08-21`). Each error names something it can't hold.

For the first, move `tool_addition` or `tool_removal` blocks into a separate system message without `clear_at`. For the second, do the same with `output_config`. For the third, shift the prompt caching breakpoint to the last block of the preceding user turn.